An operations lead who handles both budgets and hiring asks a developer how one assistant could hand money questions to one specialist and staffing questions to another. The developer points her to the Chief of Staff Agent, an example in Anthropic's claude-cookbooks repository on GitHub.

In that architecture the main agent has two subagents, meaning secondary agents that take on delegated work: a Financial Analyst and a Recruiter. The main agent reaches both through the Task tool. The component graph in `claude_agent_sdk/chief_of_staff_agent/flow_diagram.md` draws the path from the Chief of Staff Agent to its tools, from the tools to the Task tool, and from the Task tool to each of the two subagents. One level further down, each subagent runs Python scripts: the graph gives the Financial Analyst a "Python Scripts" node and gives the Recruiter a separate one.